**Q: I verified an inclusion proof for an Access Transparency event, so every field is proven, including `workspace_uuid`, correct?**

Not that one. The transparency log (beta) is an append-only, signed record of your organization's Access Transparency events, and an inclusion proof covers the log's leaf fields. `workspace_uuid` isn't among those leaf fields, so the proof says nothing about its value.

The field itself, on an `anthropic_access` activity from the Compliance API Activity Feed, is a string giving the UUID of the workspace that the content belongs to. You'll see it when Anthropic's access was scoped to a workspace. In other cases it's absent from the activity, so your code should handle the key being missing.